**Nobody kept usage logs on the Claude API project I inherited. Am I stuck reading code to guess whether prompt caching works?**

No, and code review is the wrong way to verify caching anyway: the evidence is in the usage numbers. With no history to read, you generate a small sample yourself by writing a cache probe. That is a scratch script for your project's stack which sends one representative request twice, byte for byte the same, and prints the usage meters of both responses. If `cache_read_input_tokens` is zero on the second request, the cache was not read.

Two cautions apply. The probe makes real calls, so it spends real tokens and needs approval before it runs. It may also execute the project's tools, so use a scratch environment if those tools change state.